Ramp limits on the Claude API, which cap how fast an organization's token usage on a model can grow, can apply to any model. They count input tokens and output tokens separately. Fast mode, requested with `speed: "fast"`, is also tracked apart: usage in fast mode has ramp limits of its own, distinct from the ramp limits that cover standard-speed usage of the same model.